`builtinToolPolicy` on third-party (3P) deployments was extended in Claude Desktop v1.37937.0 (2026-08-25). Besides bare tool names, it began to accept argument-scoped Claude Code permission rules, which name a tool together with an argument pattern:

```
Bash(curl *)
```

`WebSearch` and `WebFetch` are exceptions, and their entries stay bare tool names. An entry that is not a usable rule is rejected with a configuration error.